At a small nonprofit, the fundraising lead has been attaching the same brand guidelines PDF to Claude conversations and keeping a separate skill.md file of writing rules. The two have drifted apart, and she is tired of wondering which one a given draft followed.

The Jasper plugin's listing in the Claude Marketplace addresses exactly these two habits. It claims that, instead of relying on PDFs or isolated skill.md files, Jasper brings a company's brand, knowledge and guardrails into Claude, "so every output is on-brand and grounded in your business." That is the listing's own claim about the result. The material it names as coming in from Jasper includes brand voices, audiences, style guides, knowledge as context and product details. To try it, she would use the "Add to Claude" link at https://claude.com/marketplace/plugins/jasper.